**Unwritable settings file and Claude Code's default model**

When `~/.claude/settings.json`, or the target it links to, lives on a filesystem that rejects writes, Claude Code can't record the model you chose in `/model` as your default. Only the running session gets the new model. The fix depends on where the file comes from. For a file produced by another tool, put the `model` key in that tool. Otherwise, make the file writable and repeat the switch. The notice reports the operating system's error code in the form `can't be written (<code>)`, as here:

```text
Set model to Fable 5.1 for this session only · couldn't save it as your default: ~/.claude/settings.json can't be written (EROFS)
```